**Rejecting tools with an invalid `x-mcp-header`**

`x-mcp-header` is the Model Context Protocol (MCP) annotation that mirrors a tool parameter into an `Mcp-Param-{name}` header, and it comes with constraints on its syntax, uniqueness, parameter type and schema location. In revision 2026-07-28, clients using Streamable HTTP MUST reject a tool definition in which any `x-mcp-header` value violates them. Rejection means excluding that tool from the result of `tools/list`. The client SHOULD also log a warning with the tool name and the reason. Excluding only the faulty tool ensures that one malformed definition does not prevent other valid tools from being used.